Each episode file that a subtitle-proofing agent loads can add as many as 15,000 tokens to its prompt. The agent runs on Claude Haiku 5.5 through the Messages API and shortens its history automatically, with settings left untouched. Costs still spike midway through a season.

Compaction at a token threshold has a default `trigger` of 150,000. On Claude Haiku 5.5, every token of a request costs 5 times as much, output included, once the prompt passes 100,000 tokens. The default therefore lets many requests land in the expensive range.

The rule is to set `trigger` a little below 100,000 minus the prompt's largest growth between requests:

```text
100,000 - 15,000 = 85,000, so set trigger a little below 85,000
```

In Anthropic's test with 10,000-token turns, a `trigger` of 90,000 cost 70% less per request than the default.